**What stops auto mode from doing `rm -rf $SOMETHING`?**

*I'm nervous about turning on auto mode in Claude Code. If a command deletes whatever a variable points to and it's unclear what that variable holds, does it just run? And could a session alter its own transcript?*

Claude Code 2.1.205 (July 8, 2026) added safeguards for both cases. When `rm -rf` targets a variable that auto mode can't resolve from context, auto mode was changed to ask you before running the command. That release also introduced an auto mode rule that blocks tampering with session transcript files. The two protections differ in kind: the unresolved-variable deletion produces a question for you, while transcript tampering is blocked by the rule.